An amateur genealogist spends Saturday with a family-history app tracing a great-grandfather through ship manifests. On Sunday a new session begins, and the agent proposes checking those same manifests. The app's developer has been pasting hand-made summaries into each opening message to cover the gap.

Memory stores in Claude Managed Agents replace that workaround. A memory store is a collection of text documents that an agent both reads and writes, so information persists across sessions. The agent can record which archives it searched and which names were dead ends, then read those documents in the next session.

The approach still holds if the app moves its tool calls to self-hosted sandboxes, which run on the developer's own infrastructure. In that case your worker downloads the memory store into the sandbox and syncs it back to the store.